The `sandbox` object in Claude Code settings configures isolation for the Bash commands Claude runs. It accepts these keys: `enabled`, `failIfUnavailable`, `autoAllowBashIfSandboxed`, `excludedCommands`, `allowUnsandboxedCommands`, `enableWeakerNestedSandbox`, `enableWeakerNetworkIsolation`, `allowAppleEvents`, `allowNestedUserNamespaces`, `bwrapPath`, `socatPath`, `ignoreViolations`, and `ripgrep`. Alongside those thirteen keys it holds three nested objects, named `filesystem`, `network`, and `credentials`.